**Q: I'm new to the Claude for Manufacturing plugin and found a folder called `shared/contracts/`. Are these legal contracts or something?**

No, they are handoff contracts, which describe data. Claude for Manufacturing lives in the GitHub repository anthropics/claude-plugins-official, and its skills pass results to one another. Each file under `shared/contracts/` defines the shape of the data that one skill emits and another skill consumes. For example, `ncr.md` defines what `ncr-writeup` hands to `root-cause-capa`.

The folder's README opens with the premise behind these files: "A chain is not its steps. It is the joins between them, and the joins are where the wrong answers live." A chain here is a run of skills working in sequence, and the contracts specify the points where those skills meet.